**Spreadsheet tasks and the skill behind them**

Changing an existing spreadsheet without losing its formulas is one task that the Excel demo agent in anthropics/claude-agent-sdk-demos can take on. It can also build a new spreadsheet that includes formulas and formatting, read the data in a spreadsheet and analyze it, produce data analysis and visualization, and have LibreOffice recalculate formulas. All of these abilities come from one skill available to the agent, named xlsx.